**Questions and Answers: Contacts and Account Tools in Fax.Plus for Claude**

*What is Fax.Plus in this context?*
It is a Claude marketplace plugin for sending and receiving cloud-based faxes from Claude.

*Does the plugin list tools for contacts?*
Yes. Three tools name individual contacts: `create-contact`, `list-contacts` and `delete-contact`.

*Are contact groups covered too?*
They are, with the same three prefixes. The group tools are `create-contact-group`, `list-contact-groups` and `delete-contact-group`. Together with the contact tools, that makes six names.

*Which tools refer to users and members?*
The Fax.Plus listing shows `get-user` for the user, and the pair `list-members` and `get-member-details` for members.

*What about numbers and tokens?*
Numbers have their own pair, `list-numbers` and `get-number`. One tool refers to tokens, `get-token-info`.

*How do the two sets differ in their naming?*
Contact and contact group tools begin with create, list or delete. The six tools for users, members, numbers and tokens all begin with either get or list.

*Who uses the service, and where?*
The Claude marketplace listing for Fax.Plus says that healthcare, legal and financial teams in 180+ countries trust it.

*Is a fax machine required?*
The listing says it is not. It describes Fax.Plus as handling compliant document transmission without a fax machine.